A help-desk bot for a bike rental shop gets its final message back from Claude without an error, but the Go code that should print the reply is not working. Its type switch has a case for `anthropic.TextBlock`, copied from older code.

The mismatch comes from the namespace. `RunToCompletion` on the Anthropic Go SDK's beta tool runner returns a `*BetaMessage`, whose content is `[]BetaContentBlockUnion`. Text blocks in that slice narrow to `anthropic.BetaTextBlock`, so the case has to name that type in place of `TextBlock`:

```go
for _, block := range message.Content {
    switch block := block.AsAny().(type) {
    case anthropic.BetaTextBlock:
        fmt.Println(block.Text)
    }
}
```

Each element is a union, and `AsAny()` exposes the concrete block for the type switch. Inside the `BetaTextBlock` case, `block.Text` holds the words to show the customer.